Travelers who want to discover a guided tour, a day trip or another activity at their destination can do so through a plugin for Claude. The plugin handles searching, planning and booking, and its reach extends to destinations around the world. It appears among the plugins in the Claude marketplace under the name Civitatis.